**Which eval bugs count as showstoppers? I'm checking a model-comparison eval for a Claude API app before paying for a full run.**

Look first for seven defects, because each one is likely to make the numbers actively misleading:

- Infrastructure errors are scored as failures.
- "No answer" is conflated with "negative".
- The ground truth (the expected answers) is reachable by the system being tested.
- The gold answers were derived from one of the models under comparison.
- The train/test split was selected by score.
- The noise floor, meaning the half-width of the paired-difference 95% confidence interval, is larger than the effect you are looking for.
- The judge, the grader that scores outputs, is non-deterministic.

These are the most severe findings in an eval health audit, so they lead your report.